No Homebrew, a fresh Linux box and a deadline: the developer of a marina berth-booking system needs the command-line program that will run an agent's tool calls on that machine.

That program is the `ant` CLI, which ships a prebuilt worker for Claude Managed Agents self-hosted sandboxes (beta). Any one of three methods installs it:

```bash
# Script: macOS, Linux, WSL
curl -fsSL https://platform.claude.com/install/ant.sh | sh

# Homebrew: macOS
brew install anthropics/tap/ant

# From source: Go 1.26.11 or later
go install github.com/anthropics/anthropic-cli/v2/cmd/ant@latest
export PATH="$PATH:$(go env GOPATH)/bin"
```

The script suits his Linux box. The `export` line matters only after `go install`, when that directory is missing from `PATH`. Running `ant --version` confirms the installation. A Windows colleague can use the curl command inside Windows Subsystem for Linux (WSL); after signing in there, she runs her code in WSL too, so that it finds the sign-in.